Component directories placed inside `.claude-plugin/` rather than at the plugin root are the first thing to rule out when Claude Code does not automatically find a plugin's components. Next come file names, which should be kebab-case (lowercase with hyphens) with the right extensions, and any custom paths set in the `plugin.json` manifest. Restarting Claude Code reloads the plugin configuration. The four steps form the "Auto-discovery not working" entry of the plugin-structure skill, in the plugin-dev plugin of Anthropic's claude-plugins-official repository.